Between 1 and 50 events can be sent to each session right after a Claude Managed Agents deployment creates it, and an empty list is not allowed. The container configuration for those sessions comes from an environment, which the deployment references by ID. In the Anthropic Terraform provider's `anthropic_beta_deployment` resource, the event list is `initial_events` and the environment reference is `environment_id`. This list, with a sample prompt, holds one event:

```terraform
initial_events = [
  {
    user_message = {
      content = [
        {
          text = { text = "Compile yesterday's orders into report.md." }
        },
      ]
    }
  },
]
```